**Q: One of our analysts built a great skill in Claude. Is there a way for regular users to get something like that in front of the whole company, and who controls it?**

There is. On Claude Team and Enterprise plans, users can submit a skill or plugin they've built to the organization's library so that everyone can use it. The **Publishing** setting controls this, and it's in the "Policy" tab of Organization settings > Plugins & skills. It has three options:

- **Requires review:** an owner approves each submission before it's published.
- **Open:** submissions are published to the library without review.
- **Off:** users don't see the "Publish to org" button.